A web designer has just connected his time tracking to Claude and is staring at an empty message box. He wonders whether he needs special commands or has to memorize tool names before anything happens.

The Harvest plugin's listing in the Claude marketplace shows requests written in ordinary language. It gives three examples, two of which use sample project names:

- "what did I work on this week"
- "start a timer for the Acme redesign"
- "invoice the tracked time on the rebrand project"

The three examples cover reviewing recorded time, tracking new time and billing from tracked work. "Acme redesign" and "rebrand project" are only samples, so the designer would use the names of projects that his own Harvest account can access.